So that cleanup handlers get to run, Claude Code 2.1.160 began sending running shell subprocesses a SIGTERM signal ahead of SIGKILL. This ordering applies when a background session is torn down, whether by `claude rm`/`stop` or by idle reap. The release also dropped an environment variable, which does nothing when set from that version on. Its name is `CLAUDE_CODE_OPUS_4_6_FAST_MODE_OVERRIDE`.